When checking which Claude Platform features can be used under zero data retention (ZDR), a developer may ask about the reasoning Claude does between tool calls. That behavior is ZDR eligible, with one qualification, which is that Covered Models are subject to restrictions. The feature to look for by name is interleaved thinking, a part of adaptive thinking.